`"cmek_external_key_id"` is one of the update types in the `updates` array of the `platform_google_managed_project_data_controls_updated` activity, which the Claude Compliance API returns from `GET /v1/compliance/activities`. It means that the customer-managed encryption key configured for the region changed. For this type, `previous_value` is the ID of the old External Key and `current_value` is the ID of the new External Key. The entry's `region` field names the region concerned.